An empty `required` list in a Claude API tool schema fits a function whose arguments all have default values. Take the Python signature `get_current_datetime(date_format="%Y-%m-%d %H:%M:%S")`: its sole parameter already has a fallback value, so the schema omits `date_format` from the list and writes `"required": []`. The fallback itself is stated in the `date_format` property with the `"default"` key:

```python
"properties": {
    "date_format": {
        "type": "string",
        "default": "%Y-%m-%d %H:%M:%S"
    }
},
"required": []
```